Anthropic, in its August 20, 2026 post on Claude Academy, described the audience it already had for AI education: millions of people visit Anthropic.com every month to learn how to use AI. The company said it considers this a tremendous responsibility. It also said it has a team of educators dedicated to creating educational materials about using AI safely, effectively, and with intention.